`session.error` is the event to read when a Claude Managed Agents (beta) session with workflow runs stays idle after `retries_exhausted`, the stop reason for an agent turn that failed on an error. Workflow runs are executions of agent-written programs that run many agents. Find the `session.error` that came before the idle and fix the cause. After that, either send a `user.message` or read each run's `result` yourself.